**Q: Suspended sandboxes keep piling up under cma-dispatcher. I thought idle ones expired by default? Also, how many sessions get provisioned at once?**

Idle expiry is off by default. In `cma-dispatcher`, the Kubernetes dispatcher for Claude Managed Agents, `-retention-days` defaults to `0`, which means off. Give it a number of days and the dispatcher deletes suspended sandboxes that have been idle longer than that:

```sh
CMA_DISPATCHER_RETENTION_DAYS=7
```

Provisioning concurrency is controlled by `-max-concurrent-handoffs` (`CMA_DISPATCHER_MAX_CONCURRENT_HANDOFFS`), the number of sessions provisioned at once. Its default of `0` does not mean unlimited. With `0`, the dispatcher reads the replica count of the warm pool, the SandboxWarmPool that claims check out from, and it uses 8 when that read fails.